A developer writing a launch checklist for a chess-coaching agent adds two lines: "find out which header the requests need" and "turn on whatever lets us replay a run visually."

The first has a short answer. Claude Managed Agents requires the beta header `managed-agents-2026-04-01`. Beta headers give access to experimental features before they become part of the standard API.

The second line can be deleted. The session viewer, the Claude Console page that shows a session's timeline, transcript and raw events without any code, is always on for Managed Agents. It is in beta on every model, on both the Claude API and Claude Platform on AWS. The item worth checking is roles, since only Developers and Admins can access the viewer. They reach it by selecting a session at `platform.claude.com/sessions`.